The TL;DR of a Business Pulse report, as defined in the business-pulse output template of Anthropic's Small Business plugin, is a three-bullet summary. Its bullets give the three most important number-backed facts, ranked from most important to third. The template also puts a separate green, yellow or red status in the headings of three later sections, Cash & Finance, Revenue & Sales and Pipeline, for example:

```markdown
## 🔮 Pipeline — {{🟢|🟡|🔴}}
```